**`/usage`, session forking and rewind in Claude Code for VS Code**

`/usage` is a command that Claude Code 2.1.14 added to VS Code on January 20, 2026, and it displayed current plan usage. Session forking and rewind functionality in VS Code followed three days later, when Claude Code 2.1.19 (January 23, 2026) enabled both for all users.

```
/usage
```